Before her team adopts any new tool, an IT manager at an asset management firm fills in a short record, and one field asks who developed it. The plugin her analysts want carries the S&P Global name, but she wonders whether S&P Global's own people made it or an outside party did.

The Claude marketplace listing for S&P Global - Adaptive Retrieval answers this directly: the plugin was built by Kensho. The listing describes Kensho as "S&P Global's AI innovation engine," so she can enter Kensho as the builder and quote that phrase as the listing's own description of how Kensho relates to S&P Global.

In the field for what the tool does, she can note that it accepts a natural language query, routes dynamically across S&P Global data sources, generates queries and assembles cited results automatically.